A position within FHIR search results can be given in two ways, by starting index or by page number, and the two count from different bases. The index counts from 0 and has the default 0; its parameter is `_offset`. The page number counts from 1 and has the default 1; its parameter is `_page`, offered as an alternative to offset. Both definitions are those of the pagination reference in the `fhir-developer` skill of Anthropic's Claude for Healthcare plugin.